The summarization instruction recommended for client-side compaction with Claude Fable 5.1 requests a summary inside `<summary></summary>` tags, sufficient for a new context window to continue without redoing work. It lists six things to preserve:

1. Problems and how they were handled.
2. Options raised, tried, or set aside, and why.
3. Requests, decisions, preferences, constraints, and boundaries, stated exactly.
4. Where things stand now.
5. Anything open, promised, or expected next.
6. Details hard to reconstruct, such as names, numbers, dates, exact wording, and links, kept exactly.